**Q: Where does all the in-between output go while a Claude Agent SDK job is running? I'm worried about filling up the context.**

That depends on the orchestration approach. A single agent keeps intermediate results in Claude's context window. With subagents, which are workers spawned by a lead agent, the results land in the lead agent's context window. A dynamic workflow, a JavaScript script executed by the Claude Code runtime, holds them in script variables.

Workflow agents hand back their findings as a return value, which is how results reach those variables. For a task that outgrows one context window, the workflow is the approach to pick, at the cost of more tokens. It requires Claude Code v2.1.154 or later, which Python's `claude-agent-sdk` 0.2.90 and later bundle.